**I keep thinking of my next request while Claude is still busy in VS Code. Do I have to wait? And if I highlight other code afterward, which lines go with my message?**

There's no need to wait. In the Claude Code VS Code extension, sending a prompt while Claude is working queues it as your next prompt.

The queued message keeps the editor selection you had at the moment you sent it. Suppose you select a function, send a question about it while Claude is mid-task, and then highlight something else in the editor. The queued message still carries the function you had selected when you pressed `Enter`.